A cluster administrator gets a ticket from a genomics group: their small test ran fine, but a job on full genomes crashed partway through after running out of memory.

For out-of-memory errors on whole-genome sequencing (WGS) data, the sarek reference in Anthropic's Bio-Research plugin recommends setting `--max_memory '128.GB'` on the nf-core/sarek run. Added to the germline command for version 3.7.1, it looks like this:

```bash
nextflow run nf-core/sarek -r 3.7.1 -profile docker \
    --input samplesheet.csv --outdir results --genome GRCh38 \
    --tools haplotypecaller,snpeff --max_memory '128.GB'
```

The value is written in single quotes with a dot between the number and the unit, exactly as `'128.GB'`. The recommendation is stated for WGS, which matches the group's failing job.